Ines is wiring an agent into a web dashboard for a bike-rental chain. Each approval card needs a stable ID, and a card should close if the operation is cancelled.

The TypeScript Agent SDK's permission callback type, `CanUseTool`, supplies both. It takes `toolName: string`, `input: Record<string, unknown>` and an `options` object, and returns `Promise<PermissionResult | null>`. Three `options` fields are non-optional:

- `signal`: an `AbortSignal`, signaled if the operation should be aborted
- `toolUseID`: the unique ID of this tool call within the assistant message
- `requestId`: the `control_request` envelope's `request_id` (Claude Code v2.1.199 or later)

```typescript
import type { CanUseTool } from "@anthropic-ai/claude-agent-sdk";

// showCard is the dashboard's own function
const canUseTool: CanUseTool = async (toolName, input, { signal, toolUseID }) =>
  (await showCard(toolUseID, toolName, input, signal))
    ? { behavior: "allow" }
    : { behavior: "deny", message: "Declined." };
```

Returning `null` blocks the call indefinitely unless the app has already sent the response itself.